**The organization's library marketplace**

"Library marketplace" refers to one specific plugin container in a Claude Enterprise organization. The organization owns it, and its source is `manual`, which means its plugins are uploaded rather than synchronized from Git. Its role in the Plugins API is to receive uploads that do not name a marketplace. It does not exist from the start: the first upload to it is what creates it.